`compact-2026-09-04` is the beta header value for on-demand compaction on the Claude API, the feature that summarizes earlier messages into a signed `compaction` block. The header belongs on the request that asks for the summary with `"compaction": {"type": "summarize"}`. It also belongs on each later request whose history includes the resulting `compaction` block, so it isn't a one-time setting.